Nothing happens to a key inside AWS KMS when a principal manages customer-managed encryption key (CMEK) registrations on Claude Platform on AWS: no key gets created, changed, or disabled there. What the principal works with is the record of which KMS key ARNs the organization has registered. On `/v1/organizations/external_keys`, a `POST` needs the IAM action `RegisterKey` and a `GET` needs `ListKeys`. On `/v1/organizations/external_keys/{id}`, `GET` requires `GetKey`, `POST` requires `UpdateKey`, and `DELETE` requires `DisableKey`.